A drag-and-drop chatbot builder for small shops is getting a new settings panel. For every tool, its developer wants a control labeled "who may trigger this", and she has sketched a simple on/off switch.

A switch is too narrow, because the Claude API has three possibilities. The `allowed_callers` field on a tool definition controls how the tool can be called. The value `"direct"` means that Claude calls the tool itself. A code execution caller, for example `"code_execution_20260120"`, means that the call comes from inside a code execution container. The list may also hold both:

```json
{
  "type": "web_search_20260209",
  "name": "web_search",
  "allowed_callers": ["direct", "code_execution_20260120"]
}
```

Two checkboxes that write into this array model it properly. One limit belongs in the panel: on models that don't support programmatic tool calling, the `_20260209` web tools require `allowed_callers: ["direct"]`.